**My cache hit rate inside Claude batches is disappointing, even though the requests share context. Should I pre-warm the cache or change something else?**

Change the cache duration. Batches in the Message Batches API can take longer than 5 minutes to process, so for prompt caching with shared context, consider the 1-hour cache duration, which can give better cache hit rates.

Pre-warming inside the batch isn't an option. Cache pre-warming uses a request with `max_tokens: 0`, and a batch rejects that with a validation error, since every batched request needs `max_tokens` of at least `1`. The reason is timing: an ephemeral cache entry written during batch processing would likely expire before the follow-up request runs.